To see a team's Claude activity sorted into workstreams, a Claude Enterprise user selects the team, sets a range of dates, and chooses which products should be covered. The grouping comes from Claude, which works from a sample of the team's transcripts. The result is a smart report, one of the features that Anthropic announced as generally available for Claude Enterprise on October 28, 2026.